**My function returns a sentence. How do I hand it to Claude?**

*Total beginner here! My weather code produces ordinary text. Does it need to be turned into some object, and is there a special kind of message for tools?*

A plain string works as the result. In the Claude Messages API, tool output travels in a message with the `user` role. That message contains a content block with three fields: `type` set to `"tool_result"`, `tool_use_id` repeating the `id` of Claude's tool call, and `content` holding what your function produced.

```json
{
  "role": "user",
  "content": [
    {
      "type": "tool_result",
      "tool_use_id": "toolu_01T1x1fJ34qAmk2tNTrN7Up6",
      "content": "Morning fog, then sun. High of 64°F, wind 15 mph."
    }
  ]
}
```

Place it after the `assistant` message that contains the call.